**Claude Tag in a Grid channel shared within one Claude organization**

Claude Tag replies in a channel shared across several Slack Enterprise Grid workspaces when all of them belong to your one Claude organization and **Respond in all channels** is on. It works only with the access and settings on the organization's **Slack** page. Bundles, instructions and memory set on a workspace or on the channel itself don't reach it. A notice in the thread explains these limits, though not on every reply. If **How should Claude work in channels with guests** is at its default **Restrict**, the guest check runs first and can refuse the reply.